A portfolio manager views a diagram of a trade in which his wallet sent several tokens to a contract and received one back. The single returning arrow sits level with the middle of the nodes, and he asks how the positions are chosen.

The `tres-tx-story` skill in the TRES Finance plugin for Claude Code spaces arrows evenly, 34px apart, centred on `node_centre_y`, the vertical centre of the nodes. With N non-gas arrows, the first arrow's y is node_centre_y − ((N−1) × 34) / 2, and each later arrow adds 34. Outflow arrows, from wallet to contract, use the left half of the diagram. Inflow arrows, from contract to wallet, use the right half. His trade matches a special rule: with exactly one inflow and multiple outflows, the inflow arrow is centred at `node_centre_y`.